**Is the right role enough to use Dreams?**

*I hold Claude User on our project, so I assume Dreams is generally available to me on Claude Models on Google Cloud (Anthropic managed)?*

Not on the role alone. Dreams is a research preview feature, and you have to request access. The role settles the IAM side, where `roles/claude.user` and `roles/claude.admin` include the three write permissions:

```text
POST /v1/dreams                      dreams.create
POST /v1/dreams/{dream_id}/cancel    dreams.cancel
POST /v1/dreams/{dream_id}/archive   dreams.archive
```

These start, cancel and archive a dream. Both roles also have the two read permissions, `dreams.get` (`GET /v1/dreams/{dream_id}`) and `dreams.list` (`GET /v1/dreams`). Those two are all that `roles/claude.viewer` gets for Dreams.